If you stopped a Claude Code Remote Control server recently and need just its original session back, not everything it was serving, a dedicated flag does that. You have around four hours from the moment the server stopped. The process serves that single session and quits when it ends. Work from the directory where the server ran. If no record exists there, Claude Code looks at the repository's other git worktrees and uses the most recent record. The command is `claude remote-control --continue`.